**Editing an uploaded workbook, stage by stage**

Anthropic's xlsx skill points Claude to several hazards in changing a spreadsheet that a user has supplied. They can be arranged by the moment at which each one matters.

**Before writing the script.** The pip packages `openpyxl`, `pandas` and `markitdown` are preinstalled. A package should be installed only if its import fails or the command is missing. LibreOffice (`soffice`) is the other dependency, and `scripts/office/soffice.py` configures it automatically for sandboxed environments.

**Before committing to an openpyxl save.** Saving an upload with openpyxl drops its text boxes, shapes and slicers. The skill's check is to search `xl/drawings/` for the string `<xdr:sp `, including the space at the end, and to look for an `xl/slicers/` part. If either turns up, Claude is told to inform the user or to edit the sheet XML directly.

**At load time.** Two arguments to `load_workbook` protect content. An `.xlsm` file loses its macros unless `keep_vba=True` is passed. Cell text that is partly bold or italic gets flattened unless `rich_text=True` is passed, and the `.value` of such a cell then arrives as a `CellRichText` instead of a `str`.

```python
wb = load_workbook("upload.xlsm", keep_vba=True, rich_text=True)
```

**While writing cells.** A merged range accepts a value only at its top-left anchor. All remaining cells in the range are `MergedCell` objects, and their `.value` is read-only.